**`max_wait_seconds`: two days allowed? And who runs the clock?**

Async tools, Claude Messages API. Some jobs on our cluster run about 48 hours.

**Answer:** Two days is out of range. `max_wait_seconds` is an optional property of the wait tool, the tool that Claude calls to wait for a running call's result. It sets the longest that one wait can last, as an integer number of seconds from `1` to `86400`:

```json
{ "type": "wait_20261101", "name": "wait", "max_wait_seconds": 86400 }
```

Your application runs the clock. The API tells Claude the value but doesn't enforce it, so your code has to apply the limit to each wait call that it holds unanswered. Async tools are supported on Claude Opus 4.8 and newer models.